"Can't I just look one up by its ID and copy it?" A developer starting a crossword-clue helper for a puzzle magazine is also the organization's admin, and he hopes to pull a working Claude API credential out of the Admin API.

That route doesn't work. The Admin API's key endpoints, such as List API Keys and Retrieve API Key, give back a partly hidden hint and never the secret.

What he needs is a Developer API key, the secret sent with each request that calls Claude. He gets one by creating it on the API keys page of the Claude Console (`platform.claude.com/keys/api-keys`). There, **Linked account** sets the type and he picks an expiration, which can't be changed afterward. With the key in `ANTHROPIC_API_KEY`, the Python SDK finds it:

```python
client = Anthropic()  # reads ANTHROPIC_API_KEY
```